Lena, a social media manager, clicks Add on a new claude.ai connector and a second window suddenly appears on a different domain. She is unsure whether it belongs to the setup or how she will know the setup finished.

If she is adding QuickDesign's connector, the popup is expected. After Add is clicked, claude.ai opens a popup to `my.quickdesign.io/mcp/authorize`, which shows the OAuth consent screen. If Lena is not already logged in to QuickDesign, she signs in with her normal email and password, or with a magic link. The screen then asks her to Allow or Deny. When she clicks Allow, claude.ai obtains a token in the background, and the connector goes green. From then on, the `quickdesign_*` tools are available in any new chat, as the quickdesign skill's MCP reference describes.